**Sample dimension values from `GET /v1/organizations/analytics/cost_report`**

Get Cost Over Time is the Claude API's legacy cost report for Claude Enterprise organizations, called with a `read:analytics` key. Anthropic's sample result row shows the form that the dimension fields take; this excerpt keeps eight of them:

```json
{
  "claude_tag_category": "dm",
  "context_window": "0-200k",
  "cost_type": "code_execution",
  "inference_geo": "global",
  "model": "claude-opus-5-5",
  "product": "chat",
  "speed": "fast",
  "token_type": "cache_creation.ephemeral_1h_input_tokens"
}
```

The values illustrate formats. In real responses a dimension is null unless it is in `group_by[]`. New integrations should use `GET /v1/organizations/analytics/cost`.